**If my ticket-triage agent has ten sessions running, is that ten access tokens? And what about inline agents?**

It's one token per credential. Under workload authorization grants (`wag` credentials, in beta in Claude Managed Agents), each agent gets its own access token for each credential, and every session of that agent that uses the credential shares it. Ten sessions of the triage agent on one credential therefore use the same token.

A second agent that uses the same credential receives a separate token, even when both agents share the vault. Inline agents and outcome evaluations are treated differently: they don't get a token of their own, and use the token of the session's agent.